Setup of Anthropic's payments prompt block ("Payments, account numbers, and financial records") depends on whether the Claude agent should pay. For an agent that must never pay, keep the block whole, provide a tool that requests or queues a payment for a person to release, and provide no tool that can move money. For an agent meant to send payments, leave the sentences starting `Never initiate` and `Prepare the payment request` out of the system prompt, and have a person approve each payment call in their place.